The WordPress plugin for Claude gives the user two controls over the agent that works on their sites. The first is what the agent can do, which is chosen for each site. The second is whether the agent asks before every change or goes ahead on its own. The Claude marketplace listing introduces these choices with the sentence "You stay in control."